Narrow IPv4 ranges that cover just the servers you route to are the defense against server-side request forgery in a Claude Enterprise MCP tunnel installed with Helm. Work out those ranges from your routes (the named internal URLs in `values.yaml`) and include them all, because your list takes the place of the proxy's default private ranges.

```yaml
gateway:
  config:
    routes:
      docs: http://docs-mcp.example.corp:8080
    upstream:
      allowed_ips:
        - <IPv4 range for the routed servers>
```

The ranges go in `allowed_ips`, under an `upstream` key placed next to `routes`.